**Telling Anthropic skills from custom skills on an agent**

An Anthropic skill and a custom skill attached to a Managed Agents agent can be told apart by the `type` field of each entry. In the example response of the Claude API's beta Archive Agent endpoint, the Anthropic skill reads `{"skill_id": "xlsx", "type": "anthropic", "version": "1"}`. The custom one has `"type": "custom"` and the ID `skill_011CZkZFNu9hAbo3jZPRgTmx`. Both entries carry `skill_id`, `type` and `version`, and both belong to the agent's `skills` array.